# Worked example: moving a nightly job to a service account key on Claude Platform

A team runs a nightly job that calls the Claude API from a server. The job authenticates with a workspace key, the legacy Developer API key type that acts as no one. The engineer who configured it left months ago, and the key still works, because workspace keys outlast the people who set them up. The team decides to replace it for better security and observability.

**Picking the method.** The server has no identity provider, and the job doesn't run on anyone's own computer. Code in that position moves to a personal key or a service account key. Since the job is shared and unattended, the team chooses a service account key, which acts as a service account and keeps working when one person leaves.

**Getting the account.** No suitable service account exists yet. An organization admin opens the Service accounts page in the Claude Console (`platform.claude.com/keys/service-accounts`), creates the account, and adds it to the job's workspace.

**Getting the key.** The developer maintaining the job asks an organization admin to create the service account key as well.

**Setting the scope.** A personal or service account key is scoped either to one workspace or to the organization. The nightly job touches a single workspace, so the new key is scoped to the same workspace as the old key. Organization scope would be warranted only if the job needed several workspaces.

With the new key in hand, the team can deploy it to the job and then retire the workspace key.